Two things constrain a Claude Platform usage or cost report grouped by project or project tag. First, setting `time_bucket_width` or adding another dimension like `model` means the end of the range must be given in `ending_at`. Second, the Usage and Cost Analytics API doesn't allow such a report to also use the `rbac_group_ids` filter (`rbac_group_ids[]` in cURL) or the `rbac_group_id` grouping. Both rules hold in the project reporting beta, `analytics-usage-cost-2026-08-24`.